`zoomSdk.authorize({...})` is the Zoom Apps SDK call for In-Client OAuth, and the Zoom plugin's zoom-apps-sdk migration guide treats it as safe to use only when `'authorize'` appears in the `supportedApis` list returned by `zoomSdk.getSupportedJsApis()`. If it is absent, the guide's example falls back to web redirect OAuth by sending the browser to `/install`.

```javascript
const { supportedApis } = await zoomSdk.getSupportedJsApis();

if (supportedApis.includes('authorize')) {
  await zoomSdk.authorize({...});
} else {
  window.location.href = '/install';
}
```